**Q: "Cowork requires QEMU" in Claude Desktop on Linux. Which packages?**

Install the QEMU and UEFI firmware packages that the message lists, then restart the app. Cowork, the desktop app's feature for longer agentic work, uses them to host its virtual machine. In the Linux beta, the set depends on your architecture:

- x86_64: `qemu-system-x86`, `ovmf`, `virtiofsd`
- arm64: `qemu-system-arm`, `qemu-efi-aarch64`, `virtiofsd`

Ubuntu 22.04 is an exception: no `virtiofsd` package exists there, and the app uses a bundled copy instead.

Normally `apt install claude-desktop` pulls these in as recommended packages. You see this message if you installed with `--no-install-recommends` or run a minimal image that skips recommended packages. Cowork also displays the `apt install` command to run.